Responsibility, transparency and accountability in the use of AI are assigned to one specific competency in the AI Fluency Framework. A student looking for the part of the framework that secures those three qualities will find it under Diligence. The AI Fluency for Students course on Claude Academy lists Diligence fourth among the 4Ds, after Delegation, Description and Discernment.